**Briefing: Claude Code at MagicSchool**

**Who is speaking.** Chris Rohlfs is Staff Data Scientist for AI Trust, Safety, and Quality at MagicSchool, the K-12 AI platform. In a Q&A with Anthropic that was mostly about student safety moderation, he was also asked how MagicSchool's engineering team had been adopting Claude Code.

**Its place in the company.** Rohlfs called Claude Code "an integral part" of MagicSchool's AI Assisted Coding initiative. The company's attention, he said, is on infrastructure that enables and amplifies Claude Code in the development process. He named four things that MagicSchool creates for this purpose: agents, rule sets, skills and plugins.

**How engineers use it.** Rohlfs said the uses vary widely, and he gave these examples:

- Some engineers hook Claude Code up to Notion and Linear for project management.
- Rohlfs himself uses it to create and simplify documentation, or to check that content follows MagicSchool's style guides.
- Some team members have assigned it tickets. These were simpler, low-stakes tickets, and he said it handled them without incident.

**How impact was judged.** Rohlfs offered developer preference as one important measure, putting it as a question: "when you give developers a choice, what do they use?" MagicSchool surveyed its engineering team, and on the basis of those survey results, leadership upgraded the company to an Anthropic enterprise account.